# Questions and Answers: CITE-seq Data from Seurat in scvi-tools

These answers draw on the troubleshooting guide of the scvi-tools skill in Anthropic's bio-research plugin.

**Why does totalVI train poorly on my protein data?**
One cause is normalization done earlier in Seurat. Running `NormalizeData(normalization.method = "CLR")` transforms the raw ADT counts, the protein measurements in CITE-seq, while totalVI needs raw integer counts. Non-integer values, negative values and poor training results are the three listed symptoms.

**How can I tell whether the protein matrix is raw?**
Look at `adata.obsm["protein_expression"]`. Raw counts have a minimum of 0 and are integers, which `protein.min()` and `np.allclose(protein, protein.astype(int))` confirm after assigning that matrix to `protein`.

**What should I export from Seurat?**
Export the counts slot, not the data slot:

```r
GetAssayData(seurat_obj, assay = "ADT", slot = "counts")
```

**What if the expression matrix contains NaN or Inf?**
That is a different problem, attributed to missing values or corrupted data. Take a dense copy `X` of `adata.X`, count its NaN, Inf and negative entries, and then clean it:

```python
X = np.nan_to_num(X, nan=0, posinf=0, neginf=0)
X = np.clip(X, 0, None)  # Ensure non-negative
adata.X = csr_matrix(X)
```

**My batches stay separate after integration. What now?**
The guide's quick-diagnosis table gives too few shared features as the likely cause. Increase the number of highly variable genes and check the gene overlap between batches.

**And if integration goes too far?**
Over-correction is traced to integration that is too aggressive. The table's quick fix is to use scANVI with labels.